**In Anthropic's BigQuery Data Analysis example Skill, which topics go to which file? I want to mirror the routing.**

The Agent Skill's main file, `SKILL.md`, lists four datasets and links a reference file for each:

- Revenue, ARR and billing go to `reference/finance.md`.
- Opportunities, pipeline and accounts go to `reference/sales.md`.
- API usage, features and adoption go to `reference/product.md`.
- Campaigns, attribution and email go to `reference/marketing.md`.

Each line pairs topic keywords with a link, such as `**Sales**: Opportunities, pipeline, accounts → See [reference/sales.md](reference/sales.md)`.

Below that, a "Quick search" block supplies `grep -i` commands for finding specific metrics:

```bash
grep -i "revenue" reference/finance.md
grep -i "pipeline" reference/sales.md
grep -i "api usage" reference/product.md
```

Copy both parts, substituting your own topics, files and search terms.